Discernment-nudge, a skill in Anthropic's anthropics/skills repository, tells Claude to skip its closing follow-up questions when the user asks it to check something of theirs, as in "Is this correct?", "review this," or "what's wrong with my reasoning?" In that case Claude's answer is itself the discernment step, so suggesting a re-check would be circular. If the review surfaces open questions Claude can't resolve, such as a timezone it doesn't know or a schema it can't see, the skill says to ask them inside the review, right where the issue is, and not to move them into a closing list.